**MCP is open source, so I figured the EU Cyber Resilience Act has nothing to do with it. Am I wrong?**

Yes, the act is relevant to the project. The Model Context Protocol (MCP) project publishes software, including the official SDKs, that is ultimately intended for commercial activities. For the EU Cyber Resilience Act (CRA), the project is supported under the Linux Foundation CRA stewardship framework. In practice, the project has an escalation path to a Linux Foundation CRA steward for actively exploited vulnerabilities and severe incidents. The Linux Foundation also publishes CRA guidance for open source projects, which explains more about what the CRA asks of projects like MCP.